The Security posture page is the first thing to ask about when the Compliance API's Security posture endpoint, after returning 200s for an organization, returns a 404 on several runs in a row. Find someone who has access to that page and ask whether it was turned off for the organization. A no sends you to the second step, which is to contact your Anthropic representative. Your daily check, the comparison of stored attestation activities with current endpoint results, raises this with a person once for the organization.